Most days, an employment lawyer works inside other Claude plugins and never thinks to go looking for add-ons. He suspects that someone may already have built something for tasks he does by hand, but he does not want repeated prompts interrupting his work.

The related-skills-surfacer skill in the Legal Builder Hub plugin addresses both concerns. It suggests community skills based on recent activity in other plugins. For a given task, it checks whether the community has built something relevant, and if so it mentions that skill once, non-intrusively. The suggestion is therefore tied to work he has recently been doing, and the single mention leaves it to him whether to follow up.